**Token counts appear in the trace, but the streamed reply is missing**

Aisha is debugging a product-description generator. She turned on prompt recording in the Claude Python SDK's OpenTelemetry tracing, and her streamed calls show usage and a stop reason, but no generated text.

Her code calls `messages.create(stream=True)`, which yields raw events, so its span has no output content. For a streamed request, only `messages.stream()` records `gen_ai.output.messages`, because that helper accumulates the final message. Content mode must also be on:

```python
content_client = anthropic.Anthropic(open_telemetry={"traces": {"content_mode": "content"}})
with content_client.messages.stream(
    model="claude-sonnet-5-5",
    max_tokens=2000,
    messages=[{"role": "user", "content": "Describe a ceramic mug."}],
) as stream:
    for text in stream.text_stream:
        print(text, end="", flush=True)
```

Exported prompts and responses live under the backend's retention policy, not Anthropic's, so production should stay on `metadata_only` unless a data-handling policy covers exporting prompts. SDK tracing is in beta, and attribute names can change between versions.